An Owner who wants the same labels blocked in the Microsoft 365 connector and in the Claude add-ins for Office apps picks them only once. Claude Enterprise uses one list of blocked Microsoft Purview sensitivity labels for the connector and for the add-in in each Office app, so no separate list is needed for Excel, PowerPoint, Word, or Outlook.